# Who does what: tunnel operator and Owner in Claude Enterprise

Serving one more MCP server through a running Claude Enterprise MCP tunnel splits into work on the tunnel stack and work in claude.ai.

## The person who runs the tunnel stack

**Adds the route**, unless the server has one. The total has to stay between 1 and 100, because with more than 100 routes the tunnel client can't connect and none of its routes work.

**Builds the connector URL.** Every MCP server gets one custom connector. In `https://docs.abc123.tunnel.anthropic.com/mcp`, the route name is `docs`, the tunnel domain shown on the tunnel's page is `abc123.tunnel.anthropic.com`, and the server's path is `/mcp`.

**Classifies the OAuth authorization server.** If it sits inside your network, or its source-IP allowlist blocks Anthropic, it needs its own route, and its state picks the procedure:

| Authorization server | Procedure |
| --- | --- |
| Has no route | Set up OAuth sign-in, which replaces the standard steps |
| Has a route, no split metadata | Set the **Tunnel OAuth configuration**, which replaces the standard steps |
| Has a route and split metadata | Confirm that `authorization_servers` lists that route's hostname, then use the standard steps |

**Hands over** the URL, the authentication settings to choose, and any OAuth client ID.

## The Owner or Primary Owner

The standard steps happen in claude.ai:

1. Open **Organization settings > Connectors** and click **Add** or **Add connector**.
2. Pick the custom connector option, and **Web** if a type is requested.
3. Enter the URL, check or enter the name, and choose the authentication settings.
4. Keep **Tunnel OAuth configuration** off and click **Add**.

A tool call through the tunnel then confirms that the route works.